128 MB is the ceiling for a single request to two endpoint types on the first-party Claude API: the Messages API and the Token Counting API. Twice that amount, 256 MB, is allowed by the Batch API, and 500 MB is the maximum for the Files API. These three numbers are stated only for the first-party API, so an application running on another platform should check the API overview for its limits.